**Greptile's move to the Claude Agent SDK, stage by stage**

Greptile makes AI agents that review pull requests. Anthropic's customer case study gives no dates for its adoption of the Claude Agent SDK, but the account falls into stages.

**The choice.** Greptile needed an orchestration layer to direct its review tools and weighed building its own agent harness. The team of 10 engineers adopted the Claude Agent SDK instead, after co-founder and CEO Daksh Gupta concluded that the value lay in spending all of the team's time on better code review tools.

**The reallocation.** Time that would have gone to maintaining harness infrastructure went to improving codebase understanding, similarity detection and git history analysis. Gupta said the SDK let the company ship faster with far more cost effectiveness and focus deeply on specialized tooling. "We can focus all our energy on building highly specialized tools for the specific types of things we want to achieve," he said.

**A result in production.** In PhysicsNeMo, an NVIDIA open-source repository, Greptile caught a precision calculation bug. When the engineer pushed back, the agent supplied more evidence, comparing the code to similar functions across the codebase and citing relevant git history. The engineer then acknowledged that the finding was right.

**Customer response.** At Brex, Principal Engineer Jarrod Ruhdland said the company's tech stack had repeatedly proven difficult for AI to grasp. By his account, Greptile nonetheless delivered consistent review insights with a good signal-to-noise ratio, and won over even Brex's most discerning engineers.